**Max output on Claude Haiku 5.5, by API**

Max output for Claude Haiku 5.5 depends on which API handles the request. On the synchronous Messages API, the cap is 128K tokens. On the Message Batches API, the cap can be raised to 300K tokens with this beta header:

```
output-300k-2026-03-24
```

The 300K limit is a beta capability tied to batches. Batch API requests also carry a 50% discount on input and output.